A knitting-pattern shop uploads a designer's stitch charts, and an agent turns them into graded pattern documents. The owner asks what survives when old jobs are purged: the charts, the patterns, the agent's setup?

Deleting a session in Claude Managed Agents (beta) treats files by where they came from. Charts uploaded through the Files API are unaffected. Patterns that the session itself produced are scoped to that session and are permanently deleted along with its filesystem. Memory stores, vaults, skills, environments and agents are independent resources, so the purge leaves them as they were.

The purge job therefore has to download each finished pattern before it runs this Python SDK call:

```python
client.beta.sessions.delete(session.id)
```

A file written at the end of the last turn can take a few seconds to be listed, so confirm that it appears first.